**Q: 7-day vs 28-day sales rate in the inventory-planner skill: how is the gap read?**

The inventory-planner skill in Anthropic's small-business plugin compares units sold per day over the last 7 days with the same rate over the last 28 days, and it reads four patterns:

| Pattern | Reading | Action |
|---|---|---|
| 7-day roughly equals 28-day | Steady | Plan on the 28-day rate |
| 7-day much higher | Trending up, or one bulk order | Check the order detail before believing it |
| 7-day much lower | Cooling, or a stockout mid-week | Check whether stock was available all week |
| 7-day zero, 28-day positive | Stopped selling, or stocked out | Check stock history before calling it dead |

Only the steady pattern leads directly to a planning rate. The other three have two possible explanations each, so each calls for a check first.